**Q: We're on Amazon Bedrock. How do we separate zero data retention traffic for Claude's Covered Models? Workspaces?**

On Amazon Bedrock you separate it by AWS account. Use a separate AWS account for each group and send the account IDs to your Anthropic account team. Claude Models on Google Cloud (Google managed) follows the same pattern with a separate Google Cloud project for each group, and you send those IDs too. The groups are customers eligible for zero data retention (ZDR), all other customers, and your internal usage. Contact your account team before you accept the Platform Zero Data Retention terms, and wait for their confirmation that ZDR is on before moving eligible traffic. This covers Legacy ZDR for eligible platforms.